**A valid plugin request body, still a `400`**

When the input looks right and the Plugins API (Claude Enterprise) still answers `400`, inspect the version and beta values. An absent or invalid `anthropic-version` header, an unrecognized beta, a beta outside your organization's access, or a conflicting pair of betas each cause that status. These causes apply to requests that do not send the `ce-plugins-2026-09-01` beta, so first see whether yours includes it.